The memory tool is an Anthropic-provided tool on the Claude API for when Claude needs to save context across sessions. Claude reads from and writes to a `/memories` directory. The tool is client-side: Anthropic defines its name, schema and usage pattern, and the developer implements the storage backend that sits behind the directory.